**`certificate signed by unknown authority` in the setup log**

`certificate signed by unknown authority` is a message that the setup component of a Claude Enterprise MCP tunnel can log when it fails. The fix lies in the forward proxy setup. Open the forward proxy instructions, begin at "Choose what the forward proxy inspects", and work onward. On reaching **Continue the deployment**, pick the case written for a failed setup.